Moving a Claude Haiku 4.5 request from the Claude API to Amazon Bedrock's InvokeModel or Converse API means changing the string that names the model. Those two APIs belong to the `bedrock-runtime` endpoint, which identifies models with Bedrock-style IDs rather than Claude API IDs. Where the Claude API takes `claude-haiku-4-5-20251001`, the value to send to `bedrock-runtime` is `global.anthropic.claude-haiku-4-5-20251001-v1:0`.

```
Claude API:       claude-haiku-4-5-20251001
bedrock-runtime:  global.anthropic.claude-haiku-4-5-20251001-v1:0
```